The deployment wrapper at a property-management company has a tidy error handler: on any failed install, it runs `helm uninstall` and tries again. That handler is about to be used for a lease-summary agent whose sandbox chart is being reinstalled on GKE.

For self-hosted Claude Managed Agents, the handler should be switched off for this job. Running `helm uninstall` after a failed reinstall of the sandbox chart deletes the sandboxes' network policies, which the reinstall procedure otherwise keeps.

The correct response is to fix whatever caused the failure and repeat the whole reinstall step:

```bash
kubectl -n cma delete sandboxtemplates,sandboxwarmpools --all
kubectl -n cma delete secret -l owner=helm,name=cma
helm install cma kubernetes/chart --namespace cma -f cma-values.yaml --wait
kubectl -n cma rollout restart deployment
```

If only `.spec.replicas` conflicts, add `--force-conflicts` to `helm install`.